An overnight batch writes alt text for a stock-photo catalog. Most failures can simply be logged, but one deserves a different reaction: if the account has used up the money it is allowed to spend, the Rust job should stop and alert the operator.

To recognize one specific failure, the Claude API Rust SDK (in beta) exposes the API error's code through `error_code()`. Compare it with a value of `anthropic::error::ErrorCode`; the value for an enforced spend limit is `EnforcedSpendLimitReached`.

```rust
use anthropic::CallError;

match client.messages().create(params).await {
    Ok(message) => println!("{}", message.text()),
    Err(CallError::Api(error))
        if error.error_code() == Some(&anthropic::error::ErrorCode::EnforcedSpendLimitReached) =>
    {
        eprintln!("Spend limit reached, stopping: {error}");
    }
    Err(error) => return Err(error.into()),
}
```

The right-hand side is written as `Some(&...)`, wrapping a reference to the code. Searching the message text for "spend" is the approach to avoid.